Suppose Claude asks for two lookups in a single Claude API reply. The baseline Python agent loop in the Claude Cookbook's latency guide runs them one after another and answers with just one user message, listing the outputs in the order they were requested. Each output points back to its request by id, and a failed lookup is flagged as an error. With `b1` and `b2` as the reply's `tool_use` blocks and the second output `r2` an error, the message looks like this:

```python
history.append({"role": "user", "content": [
    {"type": "tool_result", "tool_use_id": b1.id, "content": r1},
    {"type": "tool_result", "tool_use_id": b2.id, "content": r2, "is_error": True},
]})
```

These entries are `tool_result` blocks, and the flag is `is_error`.